**How to trace a Claude Code self-hosted runner pool**

A self-hosted runner pool is a group of runners with a queue of Claude Code sessions. The Claude Compliance API reports changes to pools through `GET /v1/compliance/activities`. Work through these steps with the `activity_types[]` filter.

**1. Establish the pool's lifetime.** Request `claude_code_runner_pool_created`, `claude_code_runner_pool_updated` (its settings changed) and `claude_code_runner_pool_deleted`.

**2. Find the keys issued.** Two types record minting, and they concern different keys. `claude_code_runner_pool_secret_minted` is a registration key, which runners present in order to join the pool. `claude_code_runner_pool_proxy_key_minted` is an agent proxy key, which a customer-run agent proxy trades for short-lived proxy tokens; it cannot register runners. The feed never contains either key.

**3. Find revocations.** `claude_code_credential_revoked` covers four kinds of credential: runner pool keys, agent proxy keys, runner tokens and session tokens. The credential is never part of the record.

**4. Check for forced removals.** `claude_code_runner_deleted` means a runner was forcibly removed from its pool. Its sessions went back to the pool queue, except that a session already requeued repeatedly was marked stuck instead.

**5. Check for admin changes to the queue.** `claude_code_runner_pool_session_queue_updated` records an admin requeuing a session onto a different runner, dismissing it from the queue, or re-admitting it for another runner provisioning attempt.

To explain why sessions moved, combine steps 4 and 5:

```http
GET /v1/compliance/activities?activity_types[]=claude_code_runner_deleted&activity_types[]=claude_code_runner_pool_session_queue_updated
```